**`discovery` mode validation of SPIFFE tokens**

`discovery` mode is one way to register a federation issuer for Workload Identity Federation with the Claude API. Under it, Anthropic handles an incoming JWT-SVID (a SPIFFE workload's identity as a signed JWT) in two parts. It compares the token's `iss` claim with the registered federation issuers to find a match. It also retrieves the JSON Web Key Set (JWKS), which holds the signing keys, by way of that issuer's OIDC discovery document. The other mode, `inline`, has you register the JWKS directly.